Staging and production at a car rental company were cloned from one template, so both self-hosted Claude Managed Agents deployments carry the same issuer and signing key. The operator now wants the fleet agents to get their own OAuth tokens for a protected MCP server.

Workload authorization grants (in beta) provide those tokens: the server signs a short-lived JWT for an agent and trades it at an authorization server. The shared key has to go first. Prerequisites on the deployment's side include:

- the latest release on every server
- an issuer and signing key that no other deployment uses
- an API client that points at your server

The key deserves care because whoever holds it can sign as any agent. If it leaks, it keeps working until every authorization server drops it.